Backing up self-hosted Claude Managed Agents on Kubernetes before an upgrade means giving `pg_dump` a connection string that works from your own machine. Such a string contains no password, because you type that at the command's prompt, and any certificate path in it refers to a local copy of the certificate. The starting value comes from your server values file, `cma-server-values.yaml`, in a fixed order of preference: take `migrate.database.url` if it is set, and fall back to `database.url` if it isn't.